When a colleague starts presenting, Hana's engineering-collaboration app must size a window to fit the shared content, decide whether to show drawing tools, and sometimes capture the shared frames. She asks what she can learn about a share in progress.

In the Zoom Video SDK, `IZoomVideoSDKShareAction` represents that share and arrives in the `onUserShareStatusChanged` callback. The Zoom plugin's Windows guide (anthropics/knowledge-work-plugins) lists what it provides. `getShareCanvas()` returns a canvas for display, and `getSharePipe()` returns a raw data pipe with `subscribe(resolution, delegate)`. `getShareStatus()`, `getShareType()` and `getShareSourceId()` describe the share. `getShareSourceContentSize()` returns a `ZoomVideoSDKViewSize`, and `isAnnotationPrivilegeEnabled()` reports the annotation privilege. `getRemoteControlHelper()` is marked for Windows and Mac.

```cpp
ZoomVideoSDKViewSize size = action->getShareSourceContentSize();
action->getSharePipe()->subscribe(resolution, delegate);
```